**Q: Which charts does the finalize step of Clinical Trial Forecast produce?**

Eight, according to the skill's `sim_finalize.md` prompt in anthropics/life-sciences: `effect_waterfall.png`, `anchor_convergence.png`, `pos_sensitivity_curve.png`, `winners_curse.png`, `tornado.png`, `pts_vs_n.png`, `endpoint_binding.png` and `epistemic_decomposition.png`. All are matplotlib PNGs at 150 dpi, saved in `figures/`. Every figure needs a title that states the takeaway, axes with units, and a one-sentence caption stored in `figures/captions.json` as `{filename: caption}`. The prompt also tells Claude to keep any earlier figures that are still correct, so the folder can hold more than these eight.